Editing an agent's system prompt or tools on the Claude Platform leaves Claude's behavior in Slack unchanged. Likewise, an admin who adjusts a channel's model or instructions on the claude.ai admin page for Slack hasn't configured any agent on the Claude Platform. The explanation is that two separate products are involved, with no settings in common: the Platform agent belongs to Claude Managed Agents, while Claude in Slack is governed by Claude Tag.